The NIH/FDA Phase 2 and 3 clinical trial protocol template, included in the clinical-trial-protocol skill of Anthropic's anthropics/healthcare repository, instructs that all adverse events be assessed by the study clinician using a grading system defined in the protocol. The protocol must describe the method used to grade an adverse event for severity. The template notes that many toxicity tables are available and can be adapted to various study designs, and it says the choice of a toxicity table or severity scale should be made in consultation with the study Medical Monitor.